**Q: What will Claude actually catch if I hand it my underwriting model before committee?**

With your underwriting workbook and data from the S&P Global connector, Claude can flag where ratios trip policy thresholds, show which moved since the last review, and point out assumptions that don't match the statements or the borrower's own guidance.

In a sample Claude Cowork brief for a $25M revolver renewal, DSCR passed at 1.42x against a 1.25x minimum (down from 1.68x), funded debt/EBITDA passed at 3.1x against a 3.5x ceiling (up from 2.4x), and current ratio passed at 1.35x against a 1.20x minimum. Fixed charge coverage failed at 1.18x against its 1.20x minimum. Claude also flagged 8% modeled revenue growth, because the borrower had guided to 4-6%.